A grocery startup's developer, Tunde, names every cart after its owner and the date, producing values like `cart_user42_2026-03-11`. They are easy to read in logs, but a partner's client has started splitting the string to pull out the user number, and now he cannot change the format without breaking it.

These cart names are state handles: identifiers that a Model Context Protocol (MCP) server returns from a creation tool and accepts on later calls. SEP-2567 (created 2026-03-11, status Final) recommends making them opaque. Its reasoning is that a handle encoding internal structure invites clients to parse it or models to guess it, while a value such as `bsk_a1b2c3` does not. Tunde's `create_basket` tool should return an opaque `basket_id`, with details such as owner and date kept in the state that the server holds. The recommendation is non-normative guidance, not a protocol requirement.